**Routes for creating, reading, changing and retiring a service account in the Claude API?**

Five of the Claude API's beta Organization endpoints cover those operations:

```
POST /v1/organizations/service_accounts
GET  /v1/organizations/service_accounts
GET  /v1/organizations/service_accounts/{service_account_id}
POST /v1/organizations/service_accounts/{service_account_id}
POST /v1/organizations/service_accounts/{service_account_id}/archive
```

In order, they create a service account, list service accounts, retrieve one, update one and archive one. An update is a `POST` to the account's own path, and archiving is a `POST` to that path with `/archive` added. All five need an OAuth access token with the `org:admin` scope, obtained from `ant auth login --scope org:admin` or a workload identity federation rule. Admin API keys are not accepted.